Claude Managed Agents is unavailable through Claude in Microsoft Foundry, whether a deployment is hosted on Azure or on Anthropic. The same goes for the Advisor tool and four APIs: the Admin API, Compliance API, Models API and Message Batches API. Most other Claude features are supported. To confirm a specific one, read the Availability section of that feature's page, which shows whether Foundry supports it and with which hosting option.